**I'm writing a switch over `stop_details.type` for the beta Claude Messages API. I've covered `refusal` and `pause_turn`. What's left?**

Eight more types exist in `stop_details`, the structured record of why model output stopped:

- `max_tokens`: the response reached `max_tokens`.
- `server_timeout`: the response reached the server timeout.
- `end_turn`: the model came to a natural stopping point.
- `tool_use`: the model called one or more tools.
- `stop_sequence`: the model wrote a stop sequence.
- `compaction`: the server compacted the conversation.
- `model_context_window_exceeded`: the turn filled the model's context window.
- `schema_enforcement_failed`: the output didn't match your schema.

Of these eight, `max_tokens` and `server_timeout` also carry a `resumption` field. Handle a `null` value of `stop_details` too, since it is `null` when the `stop_reason` has no additional detail to report.